`AADSTS65001` is the "consent required" error for an organization's own Entra app used by the Claude Office add-in. The claude-for-msft-365-install plugin's Entra app guide gives two causes. Either *Grant admin consent* wasn't clicked on the app's *API permissions* page, or a permission was added after consent had already been granted. In the second case the earlier consent is not enough, and the admin has to grant admin consent again.